An invoice-processing agent was changed to add backup models partway through long jobs. Since then, the turn where the backups first appear fails with a 400.

This agent runs on Message Threads (beta header `message-threads-2026-08-12`), where the Claude Messages API stores the conversation and each continue request sends only new messages. Certain request fields are fixed for the life of a thread. Changing them returns a 400 with `error_code` `thread_fingerprint_mismatch`. On the Claude API, server-side `fallbacks` must be sent on every request of a thread or on none. Its value may change, but adding or dropping it triggers this error.

There are two remedies. Keep the fixed fields the same across requests, which here means sending `fallbacks` from the first request onward. Or start a new thread: send the full conversation with `"thread": {"type": "create"}` and the settings the agent now needs.